# Code review: upgrading a Python service from Claude Fable 5 to Claude Fable 5.2

The pull request changes only the model name and leaves two Messages API settings as they were:

```python
model = "claude-fable-5-2"  # was "claude-fable-5"
tool_choice = {"type": "tool", "name": "lookup_order"}
computer_tool_type = "computer_20251124"
```

**Model name: approved.** Claude Fable 5.2 shares Claude Fable 5's API surface, tokenizer, context window and output limits, and always-on adaptive thinking. Those parts of the service need no rework.

**`tool_choice`: blocking.** Claude Fable 5 accepts `auto`, `none`, `any`, and `tool`. On `claude-fable-5-2`, the two forced forms, `{type: "any"}` and `{type: "tool", name: "..."}`, return a 400 `invalid_request_error`. The token counting endpoint rejects them as well, so any counting call that carries this value also breaks. Please change it to:

```python
tool_choice = {"type": "auto"}
```

Then name `lookup_order` in the instruction, and add `strict: true` to the tool so the call conforms to its schema. If `lookup_order` was forced only as a way to obtain schema-valid JSON, JSON outputs are the replacement. Neither strict tool use nor JSON outputs is available for Claude Fable 5.2 in organizations with customer-managed encryption keys. Turns that use `{"type": "none"}` to block tool calls can stay untouched.

**Computer use tool: blocking unless this runs on Amazon Bedrock.** Claude Fable 5 takes a `tools` entry of type `computer_20251124` along with its beta header. Claude Fable 5.2 answers that entry with a 400 error on every platform other than Amazon Bedrock. Declare the computer use toolset, `computer_toolset_20260801`, in its place.